# Design Note: Tests for Nonstandard Requests Built with the Anthropic Java SDK

This test suite covers code that builds Claude API Messages requests with undocumented additions or deliberately missing fields. Three decisions shape it.

**Fixtures are created with `JsonValue.from(...)`.** `com.anthropic.core.JsonValue` represents a JSON value, and `from(...)` is the most direct way to obtain one. Primitives, lists and maps all go through the same method, nested to any depth.

```java
import com.anthropic.core.JsonValue;
import java.util.List;
import java.util.Map;

JsonValue nullValue = JsonValue.from(null);
JsonValue booleanValue = JsonValue.from(true);
JsonValue numberValue = JsonValue.from(42);
JsonValue stringValue = JsonValue.from("Hello World!");

// { "a": 1, "b": 2 }
JsonValue objectValue = JsonValue.from(Map.of("a", 1, "b", 2));

// { "a": [1, 2], "b": [3, 4] }
JsonValue complexValue = JsonValue.from(Map.of("a", List.of(1, 2), "b", List.of(3, 4)));
```

**Assertions inspect the built object.** Undocumented parameters that were added on a `MessageCreateParams` builder remain accessible after `build()`. `_additionalHeaders()` returns what `putAdditionalHeader()` added, `_additionalQueryParams()` matches `putAdditionalQueryParam()`, and `_additionalBodyProperties()` matches `putAdditionalBodyProperty()`. Nested classes such as `Metadata` use a different pair: `putAdditionalProperty()` on the nested builder and `_additionalProperties()` on the nested object.

**Omission tests expect different results per method.** Passing `JsonMissing.of()` to a builder method forces a required parameter out of the request, but only some parameters allow it. The expectations for a Messages request are:

| Omitted parameter | `create()` | `createStreaming()` |
|---|---|---|
| `model` | Throws an exception | Throws an exception |
| `maxTokens` | Throws an exception | Throws an exception |
| `messages` | Gets an error from the API | Throws an exception |

Because the `messages` row differs between the non-streaming and streaming methods, the suite keeps a separate test for each.